Browse Anthropic sources is the option in Claude for adding a plugin marketplace, a collection of plugins, curated by Anthropic. The list includes Knowledge Work, Life Sciences, Financial Services and Legal. Knowledge Work is added by default. To add another, open Customize, go to the Plugins tab, click "Add," select "Add marketplace," and choose Browse Anthropic sources. Then click "Add" next to the marketplace you want and finish with "Done."